With five directors in different cities, a corporate secretary hopes that software will send out the board approval and tell him who has signed. He asks whether the `/written-consent` skill in the corporate-legal plugin of Anthropic's claude-for-legal repository can do that.

It does neither job. The skill does not circulate the consent. Its output is for the attorney to review and then send through their own process. It also does not track returned signatures.

The skill does produce a signatory checklist, which lists the directors whose signatures are required for unanimous consent, but it describes that checklist as a starting point. Signature tracking is manual or is handled by the user's document management process. The secretary can therefore use the checklist to see whose signatures are needed, then follow the returns by hand or through the company's document management process.